Eleven failures out of fourteen on night shift looks like a cluster, but it is meaningless if that shift produced eighty percent of the parts. Three failures divided two-to-one between shifts are likewise no pattern, and saying so plainly is more useful than dressing the count up. These two examples support two rules: give the base rate with every cluster, and present small counts as small. Both rules come from the root-cause-capa skill in Anthropic's Claude for Manufacturing plugin, which ranks the base-rate problem as the most frequent way that clustering claims come to nothing.